An integration that works at the level of a system's screens fails whenever the user interface changes, whenever a session times out, and wherever multi-factor authentication (MFA) is involved. Vendors also frequently forbid it in their terms of service. These are the reasons the `custom-connector` skill in Anthropic's Claude for Manufacturing plugin gives for advising against the approach. Its seven-tier access ladder, a ranking of paths to a plant system's data, still names the option so that the list is complete: it is Tier 6, screen-level automation, also called RPA.